When a mockup handed to engineers needs to match what they will actually build, it helps for the prototype to use the team's design system, and Claude Design can produce one that does. People who do not want to write code or touch markup are a good fit for it as well: they get a working UI prototype, then adjust layout, copy or interactions on the canvas, by leaving a comment, or by asking Claude. Exploring directions is another reason to choose Claude Design, since several variations can be generated and compared fast.